**Which file to open in a Claude Security `patches/` folder**

After a fix job, the Claude Security plugin for Claude Code leaves four kinds of file in `<report dir>/patches/`, all rendered by `patch_artifacts.py`. A *unit* is one selected finding. The right file depends on the question.

**You want the whole run at a glance.** Open `PATCHES.md`, the one-page index.

**You want the account of one unit.** Open its note, `F<n>.md`.

**You want the change itself.** Open `F<n>.patch`. It is the raw diff git wrote, `F<n>.diff`, with a `#`-comment header above the first `diff --git` line. The header names the finding and gives the trust label, the three claims with their evidence, a coverage notice when `untested` is true, and the one-line apply command. There is no need to strip the header, because `git apply` ignores it.

**You want to process results with a program.** Read `patches.jsonl`, which has one record per unit with these fields:

```
id, status, base, patch, note, claims, untested, tests_run,
reviewed_paths, attack_paths, attempts, confirmed, diffstat,
apply_check, decline_reason
```

The `base` field is the revision every patch applies to.

**You want to know how far to trust a patch.** Read the trust label, "verified by a panel of agents". The panel consists of the independent verifier and a fresh reviewer, whose job is to challenge the diff for an attack path it opens or a route it leaves open to the finding's exploit. According to the plugin's patch specification, the label shown to the user is always this verification and never "tested" or "untested". Missing test coverage is reported separately, through the coverage notice.